A technical writer finds that her pages go stale whenever developers merge code, while the tester beside her dreads replacing an aging tool that checks screens for visual changes. Both wonder whether such chores have been automated for long anywhere.

At Doctolib, Claude workflows of this kind had run for more than a year by the time of Anthropic's case study, and the healthcare company's remote agents build on them. A scheduled job updates technical documentation with every code change. Automated Claude reviews run on Doctolib's main infrastructure repository. The tester's problem has a precedent too: early on, Doctolib used Claude Code to replace its entire legacy visual regression testing infrastructure. Nicolas Klarman, Staff Engineer at Doctolib, said of that project, "We completed the migration in hours, not weeks."